# A borrowed teardown script with one flag too many

The developer of a board-game rules assistant keeps a shell helper from other projects that resets any local stack with `docker compose down -v`. He plans to reuse it while moving self-hosted Claude Managed Agents on Docker Compose to a newer release.

That helper must not be used here. Adding `-v` to `docker compose down` deletes the database of the deployment. The upgrade stops the old stack with the plain form:

```bash
docker compose down
```

Changing folders gives no protection. The old Compose directory and the new archive's `compose` directory control the same stack, so `docker compose down -v` run in either one removes the database. This stays true after the upgrade has succeeded, when the old folder looks like a leftover. Any script or shell alias that appends `-v` should be kept away from both directories.